**I recall the write-spec skill suggesting a deadline on open-ended investigations, something like two days and then the item gets dropped. Is that correct?**

That's correct. The write-spec skill in Anthropic's product-management plugin recommends time-boxing investigations, meaning that they get a fixed time limit, as one of its ways to prevent scope creep. The example rule it gives is "If we cannot figure out X in 2 days, we cut it".

The rule has two parts: a limit on how long the team investigates, and a consequence decided in advance, which is that the item is cut if it's still unresolved. The 2 days figure appears as the skill's example wording for such a rule.